**Different ways an agent comes to be needed**

A Claude Code plugin agent may be wanted because the user asked outright for its job, because the assistant finished relevant work and calls it unprompted, because the user hinted at a need without naming it, or because it should follow a particular pattern of tool use. Anthropic's plugin-dev plugin labels these cases explicit request, proactive triggering, implicit request and tool-usage pattern. Its agent-development skill's `triggering-examples.md` suggests that authors aim for 2-4 scenarios spread across these axes.